A subtitle-polishing plugin ships with a helper function that glues a vendor name onto the model string for every host other than Anthropic's own API. The author wrote it on a guess that each cloud wants its own spelling.

For Claude Opus 5.5 the helper does too much. The plain model ID works on five platforms:

```
claude-opus-5-5
```

Those five are the Claude API, Claude Models on Google Cloud (Google managed), Claude Models on Google Cloud (Anthropic managed), Microsoft Foundry, and Claude Platform on AWS. A studio running the plugin through Foundry and one running it through either Google Cloud option send the same string.

The author can reduce the helper to two special cases. Amazon Bedrock uses `anthropic.claude-opus-5-5`, and Amazon Bedrock (bedrock-runtime) uses `global.anthropic.claude-opus-5-5`.